Published per-language scores exist for Claude Haiku 5.5, Claude Sonnet 5.6, Claude Opus 5.6 and Claude Fable 5.2. A developer can look up Arabic, Bengali, Simplified Chinese, French, German, Hindi, Indonesian, Italian, Japanese, Korean, Brazilian Portuguese, Spanish, Swahili or Yoruba, which makes 14 languages in addition to the English baseline. Anthropic draws these numbers from Global-MMLU, a multilingual benchmark, and states each as a percentage of the model's English score.